**Resuming after a dropped connection**

A Model Context Protocol (MCP) client that loses its connection while subscribed to events has two concerns: picking up again, and knowing whether anything was lost. Replay of missed events is not guaranteed, since each event type may or may not offer it. The Events extension in SEP-3415 (created 2026-10-05), defined from protocol revision `2026-07-28`, reports skipped events with `truncated: true`. For resumption it gives the client a server-defined, opaque value called the cursor.